FactSet is the data provider used in the Retrieve phase of Claude Academy's portfolio performance review workflow, a financial analysis workflow run with Claude. The user asks Claude to pull performance and fundamental data for every holding, with a prompt that begins "Using FactSet, retrieve the following for my technology holdings (MSFT, AAPL)". The workflow assumes that the necessary integrations are already enabled. Using a provider's data may also require a separate subscription or API key from that provider.